**A split allowlist that doesn't match its declaration**

Suppose a proxy declares three header lines with `;n=3` but sends only two of them, or sends a fourth. The request to Claude then fails with a 400 status. The same happens when the `;n=K` line count is itself invalid or when the organization UUIDs total more than 500. Tenant Restrictions, available to Enterprise plans and Console organizations, report all of these cases as "Malformed anthropic-allowed-org-ids headers".